**Q: My long responses sometimes stop at a limit. Can the Anthropic Go SDK pick up where a response left off, and can I control how long the server keeps working?**

Yes to both. Version 2.27.0 of the Anthropic Go SDK (anthropic-sdk-go), released 2026-12-22, added support for resumption and server timeouts. To continue a response that stopped at a limit, send the `resumption-2026-10-08` beta and enable `resumption`. The `server_timeout_minutes` setting controls how long the server works on a request.

The upgrade carries one change for existing code. In the beta types, `stop_details` became a union in 2.27.0, meaning that it can hold more than one type of value. Code that handles refusals must check the type of `stop_details` before reading a refusal's fields.